**How to draw on the Plant context when consolidating data**

The `## Plant context` block holds plant-specific information that the data-consolidate skill of Claude for Manufacturing reads. These steps cover two of its uses.

**Step 1: speak the plant's language.** The plugin's `onboarding` skill records what a plant calls its join keys (the identifiers shared across systems) and its organizational units: job, work order or traveler; cell, line or work center. Find the `Vocabulary` line for the relevant site and use those words in every output.

**Step 2: handle a missing profile.** Fall back to the skill's canonical names, state that they are canonical and not the plant's own, and ask once per session instead of once per output.

**Step 3: join the machine-hour inputs.** Routings and operation actuals are what `quote-build` uses to derive machine hours. Join a routing on part, and an actuals row on production work order and part. No seventh join key is involved. Work center is carried as a pair like a key, but it is mapped, which is the next step.

**Step 4: map work centers to cells.** Open the `Machine classes` table under `### Machining data`. The `Work centers` column lists which work centers belong to each machine class, and the `Cell` column names the cell. Use it to fill `cell` on both the routing tab and the operation actuals tab.

**Step 5: report the gaps.** List any work center that appears in no row of the table, with `cell` null. When the whole table is absent, leave every `cell` null and say a single time in the report that the map is missing from the Plant context.